Someone who wants interactive 3D scenes and models rendered while working with Claude can find a demo tool for that purpose among the Claude marketplace plugins. The tool uses the Three.js library to do the rendering, and it is called Three.js 3D Viewer. Its listing, which carries an "Add to Claude" link, is at claude.com/marketplace/plugins/threejs-3d-viewer.